An older desktop automation on the Claude API can move to the current toolset form of computer use. If its tool declaration says `computer_20250124` or `computer_20251124`, it uses one of the earlier versions, and both have a migration path. Computer use lists two beta headers, `computer-use-2025-01-24` and `computer-use-2025-11-24`. The migration target, for models that accept it, is `computer_toolset_20260801`.